A developer on an internal tools team has coding agents running across the company and wants to see what they are doing as it happens, with a way to step in. Searching for how others handle this, he finds that Uber has released its own tool. AI Detection and Response, abbreviated ADR, is a product that Uber open-sourced. It is designed to do two jobs in the agent harnesses that Uber deploys: gather real-time telemetry and take real-time action. Uber's Chief Information Security Officer, Philip Martin, described ADR as recently open-sourced in an interview Anthropic published on October 13, 2026. He mentioned it while saying that Uber had done "a ton of work since the very beginning" on how it deploys AI safely within the company.